# Briefing: what `setCustomAccountName` accepts

**Subject.** `setCustomAccountName` is the TRES Finance GraphQL mutation that names a contact in the address book. This briefing covers how the tres-import-contacts skill in the TRES Finance plugin for Claude Code uses it.

**Signature and variables.** The mutation takes `identifier: String` and `labelValue: String`. The skill fills them this way and asks for `accountTxsSummary { accountIdentifier displayName }` in return:

```json
{
  "identifier": "<the address>",
  "labelValue": "<the contact name>"
}
```

**Address case.** Mixed-case blockchain addresses go in exactly as the file has them. The mutation accepts addresses as-is, so the skill's instruction is to pass the original value and not normalize it.

**Characters in names.** TRES handles unicode in labels, according to the skill, so special characters in a contact name are passed through untouched. Comma-separated tags do get cleaned up: the extra spaces around each tag are trimmed.

**Unknown addresses.** An address needs no transaction history in TRES. The skill states that this mutation and its companion for tags, `setCustomAccountNameLabelTags`, both work for addresses that TRES has never seen in a transaction and create the address book entry anyway.

**Repeated calls.** For names, the mutation is idempotent, which means that sending the same name for the same address again gives the same outcome. The skill builds its retry advice on that property. After an import with failures, it suggests running the skill again with the same file, since contacts that were already imported are simply updated.